Moving four hundred staff shifts from one rota program to another takes a hotel group's agent hours, and the developer watches every request grow heavier than the last. With Claude's computer use tool, each screenshot adds roughly 1,000–1,800 input tokens, so 100 of them amount to about 100,000–180,000. The Claude API also limits image count and request size, and the history needs shortening before either limit is reached.

The right method depends on the model. On models with preserved thinking, removing an older screenshot invalidates the thinking that came after it. For those, the developer should avoid pruning and use on-demand compaction, a beta feature. On other models, pruning, which means removing older screenshots from the history, is the recommended approach. So the developer first checks whether the chosen model has preserved thinking and then builds the matching cleanup into the loop.